A bike-repair help bot sometimes sends Claude reasoning from before its system prompt was edited. Its developer wants two things: to decide what the Claude API does with that outdated reasoning, and to see in the response which blocks were affected.

Both come from one beta header, `thinking-binding-controls-2026-08-01`. On the request side it adds `thinking.block_binding.prefix_mismatch_behavior`, which picks the outcome when a thinking block fails the prefix check, the comparison of `system`, `tools`, and earlier messages on models with preserved thinking. On the response side it adds the `input_transformations` array. In the Python SDK, the header goes in `betas`:

```python
client = anthropic.Anthropic()

response = client.beta.messages.create(
    model="claude-opus-5-6",
    max_tokens=16000,
    thinking={
        "type": "adaptive",
        "block_binding": {"prefix_mismatch_behavior": "error"},
    },
    messages=[{"role": "user", "content": "Why does my chain skip gears?"}],
    betas=["thinking-binding-controls-2026-08-01"],
)
print(response.input_transformations)
```

Sending the setting with thinking off is a 400 error on every model.